**Lab exercise: measure what prompt caching saves on a Claude API agent**

**Goal.** Observe the dollar effect of prompt caching, which is caching context that repeats between requests, and learn to price it.

**Background.** Some Claude Platform levers lower spend with no effect on quality; these are called free wins. In Anthropic's guide to optimizing for cost and intelligence, none of them is larger than prompt caching. As a reference point, Anthropic's 20-issue triage job on Claude Sonnet 5 cost $3.36 USD a run with caching off. With caching and input trimming together it cost 88% less.

**Materials.**

- The cost optimization cookbook at platform.claude.com/cookbook/cost-optimization-cost-optimization, a runnable notebook that starts from a working agent, applies levers singly, and shows cost per task after each step.
- The prompt caching documentation at platform.claude.com/docs/en/build-with-claude/prompt-caching, which explains setup, cache lifetimes and diagnostics.
- The Claude Platform Pricing page, where up-to-date per-token prices for all Claude models are published.

**Procedure.**

1. Run the notebook from start to finish and write down cost per task after every step.
2. Subtract each figure from the one before it to find what that lever contributed.
3. Read the setup and lifetime material, then turn on caching in an agent of your own.
4. If the saving is smaller than you expected, work through the caching diagnostics.
5. Price your token usage with the rates for the exact model you ran.

**Caution for step 5.** A cache read does not cost the same on every model. The $0.20 USD per million tokens used to price the August 19, 2026 Claude Sonnet 5 runs applies to that model's list price and should not be carried over to another model.